**Q: I'd rather be notified than poll. What webhook support has the Anthropic TypeScript SDK picked up for organizations, user profiles and external keys?**

It came in three steps. Version 0.137.0 (2026-10-20) added organization webhook endpoints and user profile enforcement events. Version 1.7.0 (2026-11-09) added the `user_profile.program_status_updated` webhook event and made organization webhook endpoints accept it. Version 1.10.0 (2026-11-17) added webhook events for external key failure and recovery.

Pick the Anthropic TypeScript SDK version by the newest event that you need: 1.7.0 for `user_profile.program_status_updated`, and 1.10.0 for the external key failure and recovery events.